**Q: How far back does the Opus line go on Claude Platform on AWS? We pinned an older version a while ago.**

It goes back to Claude Opus 4.5, but that oldest entry is deprecated. Seven Claude Opus models are available on Claude Platform on AWS:

| Model | Model ID |
| --- | --- |
| Claude Opus 5.6 | `claude-opus-5-6` |
| Claude Opus 5.5 | `claude-opus-5-5` |
| Claude Opus 5 | `claude-opus-5` |
| Claude Opus 4.8 | `claude-opus-4-8` |
| Claude Opus 4.7 | `claude-opus-4-7` |
| Claude Opus 4.6 | `claude-opus-4-6` |
| Claude Opus 4.5 (deprecated) | `claude-opus-4-5` |

Check which ID your code pins. If it is `claude-opus-4-5`, plan a move to one of the other six. Deprecation and retirement dates on this platform follow the first-party Claude API's lifecycle schedule.